`MessageCreateParams.builder()` opens a request definition in the Anthropic Java SDK. On that builder, `.maxTokens(1024L)` sets the token limit, `.addUserMessage(...)` adds the user's turn as a string, and `.model(...)` chooses the model through a constant of the `Model` class, for instance `Model.CLAUDE_OPUS_5_6`. Calling `.build()` at the end produces the parameters object for the Claude API call.

```java
import com.anthropic.models.messages.MessageCreateParams;
import com.anthropic.models.messages.Model;

MessageCreateParams params = MessageCreateParams.builder()
    .maxTokens(1024L)
    .addUserMessage("Hello, Claude")
    .model(Model.CLAUDE_OPUS_5_6)
    .build();
```